**Session archive and delete: what open workflow runs report**

A session archive that succeeds in Claude Managed Agents (beta) ends every open workflow run with `{"type": "stopped"}`. A workflow run executes an agent-written program in phases. After the archive, the run's `workflow_run.status_ended` doesn't arrive on the event stream, and neither does the `workflow_run.phase_ended` of a phase that was still open. List the session's events to read both. A session delete that succeeds behaves differently: no `workflow_run` event reports the end of the session's runs at all.